**A coworker told me Resumable Messages is Opus-only. We route cheap jobs to Haiku. True?**

Your coworker is mistaken. The Resumable Messages beta on Claude Platform (beta header `resumption-2026-10-08`) covers five model families:

- **Fable:** `claude-fable-5-2`, `claude-fable-5-1`, `claude-fable-5`
- **Mythos:** `claude-mythos-5-2`, `claude-mythos-5-1`, `claude-mythos-5`
- **Opus:** `claude-opus-5-6`, `claude-opus-5-5`, `claude-opus-5`, `claude-opus-4-8`
- **Sonnet:** `claude-sonnet-5-6`, `claude-sonnet-5-5`, `claude-sonnet-5`
- **Haiku:** `claude-haiku-5-5`

Haiku works, then, provided your jobs go to `claude-haiku-5-5`, the one Haiku model on the supported list. Among the 14 supported models, `claude-opus-4-8` is the only one with a version number below 5.